**Q: We never set `otlpContentCapture`, yet prompt text from Claude Cowork is showing up in our OpenTelemetry logs. Isn't unset supposed to mean metadata only?**

Unset means metadata only on current versions of Claude Desktop. Some older versions send content when the `otlpContentCapture` device policy isn't set, and that content can include prompt text, Claude's responses, and tool inputs. Those versions switch to metadata only once they update.

On versions that support the policy, you can turn content off before the update by setting `otlpContentCapture` to an empty list, written as these two characters:

```
[]
```

Deploy the policy with your device management tool. OpenTelemetry monitoring for Cowork is a Team and Enterprise plan feature.